**I've written generative sketches for years, so I'm curious what ground the written philosophy in Anthropic's algorithmic-art skill is supposed to cover. Which topics does it ask for?**

The `algorithmic-art` skill in `anthropics/skills` asks Claude to capture the algorithmic essence of its philosophy, the written aesthetic movement that precedes the p5.js code, by expressing how it manifests along five lines. These are computational processes and mathematical relationships; noise functions and randomness patterns; particle behaviors and field dynamics; temporal evolution and system states; and parametric variation and emergent complexity.

Separately, the skill names four things the philosophy must emphasize: "Algorithmic expression. Emergent behavior. Computational beauty. Seeded variation."